# Choosing a route for regulatory work in Claude Cowork

Claude Cowork offers several ways to handle regulatory change. The right one depends on the question in front of you. The first three below are skills in the Regulatory Legal plugin.

**You are starting out and want monitoring that fits your team.** Run `/cold-start-interview`. The interview assembles your watchlist, indexes your policy library and learns your materiality threshold, meaning your bar for which developments matter. Its purpose is a monitor that brings up signal and holds back noise.

**You want to know what has appeared recently.** Use `/reg-feed-watcher`. It checks the regulatory feeds at the moment you run it and reports what has arrived since the previous check, with your materiality threshold applied as a filter.

**You already have one rule in mind.** Choose `/policy-diff`, which compares that specific regulatory change with the indexed policy library. The result shows the policies that the rule touches and the gaps it exposes.

**The plugin is not available to you.** If an admin manages plugins and has not made Regulatory Legal available yet, skip it. The plugin is optional for drafting a compliance brief, and a plain prompt asking Claude to read the regulation against your product descriptions and current policies works without it.

**You want briefs that follow your own standards each time.** Build a custom skill. Tell Claude your rules for the task, such as your jurisdictions and memo format, and then send:

```
Make what we've done in this task so far into a skill called /applicability-brief.
```

Review the skill, and save it if Claude hasn't already done so. Sharing it with teammates gives their briefs and action tables the same structure as yours.